A product manager is writing his 2026 roadmap and must justify moving from simple automations to harder projects. His director asks whether other companies intend the same. According to The 2026 State of AI Agents Report from Anthropic, most of those surveyed did. In the late-2025 survey run with the research firm Material, 81% of organizations planned to tackle more complex use cases for AI agents in 2026. The report adds two details: 39% were developing agents for multi-step processes, and 29% were deploying them for cross-functional projects. These numbers describe plans for 2026 as reported by over 500 US technical leaders in late 2025, so in the roadmap he should cite them as stated intentions and not as completed work.